**Can a workspace limit give one team more Claude API capacity than our organization has?**

*My idea was to set a very high rate limit on our production workspace so it stops getting throttled at the organization ceiling.*

That won't work, because a workspace limit cannot raise your organization's limits. Workspace limits exist to set lower bounds within the organization: you can give each workspace a spend limit and rate limits to protect workspaces from overuse.

You can still help production by limiting your other workspaces, which leaves part of the organization's capacity out of their reach. If the organization ceiling itself is too low, ask for more with **Request tier increase** on the Claude Console's Rate limits page. Note that Claude Platform on AWS doesn't offer per-workspace rate limit configuration.